**The New scheduled task dialog in Claude Code Desktop**

The **New scheduled task** dialog creates a local scheduled task (Claude Desktop 1.1.5368 or later):

1. In the **Code** tab, click **Scheduled** in the sidebar or its **More** menu.
2. Click **New task** or **New**, choosing **Set up manually** if offered.
3. Enter a name and instructions.
4. Under **Advanced settings**, **General** tab, turn on **Only on this computer**.
5. Select a **Local folder**; **Create** is unavailable until then.
6. Pick a schedule preset in the **Trigger** card.
7. Choose a permission mode and model.
8. Click **Create**, and trust the folder if asked.